The Meltwater MCP server, listed on the Claude marketplace and requiring an active Meltwater subscription, has six listening tools, meaning tools whose names start with `listening_`:

```
listening_create_search
listening_delete_search
listening_get_search
listening_list_filter_sets
listening_list_searches
listening_update_search
```

Four of the names end in `_search` with the verbs create, delete, get and update, while two use the verb list.